Invented legal citations create professional responsibility exposure, according to a skill in Anthropic's claude-for-legal repository, and so that skill leaves unfilled citations unfilled. A placeholder is replaced only if the user supplies the authority or a connected research tool returns one; otherwise it remains in place. Researching citations is listed as outside the job of this skill, `/ip-legal:cease-desist`, which drafts and triages cease-and-desist letters in the ip-legal plugin.